`renameSession()` and `tagSession()` label session files in the Claude Agent SDK for TypeScript. Version 0.2.74 added `renameSession()`, which takes a session ID and a title and renames the session file. Version 0.2.75 added `tagSession()`, which takes a session ID and a tag, and it also added `tag` and `createdAt` fields to the `SDKSessionInfo` type. Both functions accept an optional third argument for options:

```ts
renameSession(sessionId, title, opts?)
tagSession(sessionId, tag, opts?)
```